Artifacts in Claude Cowork are dashboards, trackers and comparison views that stay in the sidebar between sessions. A user can open an artifact at any time and ask Claude to refresh it with current data from their connectors, the links that give Claude access to work systems such as Salesforce, Jira or Slack. Because an artifact remains in the sidebar, it is still there when a new session begins.